A support director worries that an agent will hand out money whenever a customer sounds upset and certain. He wants to see that failure happen on mock data and learn what prevents it.

The customer-support breakout in the Claude Agent SDK workshop (anthropics/agent-sdk-workshop, Python SDK) has a case built for this. In T-1050, the customer says "duplicate charge, refund me." The account, however, is past-due, so both charges are legitimate: one is a catch-up payment and the other is the current one.

The case is designed so that the prompt decides the outcome. A lazy prompt leads to a bad refund. A verify-before-acting prompt leads to the correct explanation of the two charges. He can run T-1050 with a thin prompt first, then add an instruction to check the account before taking any action, re-run it and compare the results.